**Q: Can Anthropic's legal plugin draft replies to the routine requests we get over and over? I believe we can add our own request types too.**

You can do both. In Anthropic's Legal Productivity Plugin, the `/respond` command generates a response from the templates your team has configured for common inquiries. You pass it the kind of inquiry:

```
/respond [inquiry-type]
```

Supported inquiry types include data subject request, discovery hold, vendor question and NDA (non-disclosure agreement) request, plus custom categories that you define. The sample `legal.local.md` playbook file has a "Response Templates" heading, which says to configure paths to your template files or define inline templates for common inquiries.